Next month, the developers of a solar-panel monitoring dashboard switch Claude Code from pay-as-you-go API keys to Claude Enterprise. Their API organization has an agreement that prompts aren't stored, and the migration plan lists it as "carries over, nothing to do."

That line needs to change. The existing agreement is Legacy ZDR (legacy zero data retention), the Claude API arrangement that keeps prompts and responses from being stored at rest after a response is returned, except where needed to comply with law or combat misuse. Claude Code used through Claude Enterprise is covered by a separate offering, named ZDR for Claude Code on Claude Enterprise. It applies only when Anthropic has enabled it for that Claude Enterprise organization.

The plan should include requesting enablement. The steps, and the features that this offering disables, are at code.claude.com/docs/en/zero-data-retention, which applies to Claude Enterprise organizations only.